"Now recommend the cheapest one and explain why." A developer building a car-rental comparison bot on the Claude API appends that line to the price list his lookup function returns, since it seems the handiest place to steer Claude's next reply.

That function's output reaches Claude in a `tool_result` block, the content that carries a tool's output back into the conversation. A developer's own instructions do not belong there. Claude is trained to treat instructions found inside tool results as potentially untrusted third-party content, so it may refuse to act on them or ask the user to confirm them.

The `tool_result` should hold just the data: the cars and their prices. The request to recommend the cheapest option moves out, either into a `user` turn after the `tool_result` block or, on supported models, into a mid-conversation system message.